**Q: I've been sending the same resume to product management, design and research openings because it's all the same experience anyway. Is there a better way with Claude?**

The experience is the same, but the emphasis can change per role, and Claude can show you how. It can work from a skills portfolio log, which is a record of your completed projects, skills with proof points and quantified achievements. Using that evidence, Claude explains how to adapt the resume for each kind of role and what to bring forward.

Try: "Using my portfolio log, show me how to adapt my resume for PM, design, and research roles—what should I emphasize for each?" Claude can also teach you what makes each version effective.